**Q: I'm new to this. We have a product, but I don't really know at which points we should be messaging users. Can the Knock plugin for Claude look at our code and suggest some?**

The knock-lifecycle-opportunities skill in the Knock plugin is meant for that job. It scans a product codebase for activation, engagement and retention moments, then recommends lifecycle messaging opportunities, meaning places in a user's time with the product where a message could be sent. Its description on the Claude plugin marketplace says to use it when finding onboarding, churn, trial or habit-forming notification candidates.